**Building the Evidence Timeline in the root-cause-capa Skill**

The root-cause-capa skill, part of Anthropic's Claude for Manufacturing plugin, investigates why a nonconforming part was made. Its first step places sensor, inspection, production and maintenance data on one zone-aware timeline around the event. The skill describes this as most of the work and as its highest-risk step, because plant systems disagree about time: some record plant local time, some record UTC, and some record no zone at all.

Claude is told not to assume how the clocks relate. The clock for each source and the measured skew are read from the `## Plant context` block, and the alignment is then confirmed against an event that appears in two sources. If alignment cannot be verified, the instruction is to refuse to correlate and to state which conclusions still stand. Clustering by material lot is one that survives, since it does not depend on the clocks.

Work orders face a separate test before they count as linked evidence. A work order is a *data join* only when a record ties it to the lot, the part or the event, such as a lot number on its row or a receipt against it. When the only mention of a work order is in the free text of the NCR (the nonconformance report), it still goes on the timeline, labelled "per NCR text, not a data join", and each conclusion that rests on it says so.

The skill gives its reason through an example. If three work orders are called a clean traceability join while the data ties the heat to only one of them, the suspect scope grows on an assertion, and the scope is the number a customer gets told.